# The callback step of MCP server sign-in in Claude Desktop

When a user signs in to a remote managed MCP server that uses OAuth, Claude Desktop sends them to the identity provider in the browser and receives the result on a loopback listener on the device. By default the redirect URI for that listener is `http://127.0.0.1:53280/callback`. Three sign-in failures involve this return trip. Their messages appear in Claude Desktop or in `main.log`, which is kept in the logs directory on the user's device.

The first concerns the port. A port-in-use error means that another process holds the callback port, which is `53280` unless the entry sets a different one. The remedy is to free the port and sign in to the server again. In Claude Desktop 20.24353.0 or later, when port `53280` is in use or Windows reserves it, Claude Desktop registers its own client with another port, so an authorization server where clients register themselves should allow any port of `127.0.0.1`.

The second is a callback timeout in `main.log`, which has two possible causes. The user may not have finished in time: the limit is 30 minutes, or 120 seconds before Claude Desktop 20.3155.0, and a sign-in started from a test in the in-app configuration window has 120 seconds in every version. Or the authorization server may have rejected the redirect URI. Check the registered redirect URI, then repeat the sign-in.

The third is a rejected referrer host, which `main.log` names during sign-in. It occurs when the identity provider completes sign-in from a host other than the one in its authorization URL. An administrator resolves it by adding the named hostname to **Additional redirect referrer hosts**. In an MDM or bootstrap configuration, the matching key on the server's `managedMcpServers` entry is `oauth.additionalRedirectReferrerHosts`.